**Can show vs. can only rotate: why does that matter for a Tunnel token?**

*Research preview MCP tunnel in claude.ai, suspected leak.*

That difference selects your leak procedure. A **Tunnel token** appears on a research preview tunnel's page when the organization lacks access to MCP tunnels. In that situation the page has neither a banner nor a **Beta token**, so the usual signals are missing and you go by what the page lets you do with the token.

If you can show the token's value, treat the tunnel as though it carried the banner "This is a beta tunnel" and follow those steps, which end in a permanent archive. If rotating is the only action available, follow the steps written for a **Beta token**.